Engineers at a fitness-tracker company love their reviewer's comments since it moved to Claude Sonnet 5, because nearly every one is valid. The metrics owner is unhappy, since the benchmark shows more known bugs going unmentioned. The prompt still tells the model to "be conservative."

Both groups are right, because they are looking at different measures. Precision is the share of reported findings that are real, and recall is the share of real bugs that get reported. Under a conservative code-review prompt, precision on Claude Sonnet 5 typically rises, while measured recall can fall. The fall can happen even though the model's underlying bug-finding ability has improved, because Claude Sonnet 5 might identify a bug and then leave it unreported as below the stated bar.

To win recall back, the company can rewrite the prompt to ask for coverage and move confidence filtering out of the step that finds issues.